**Identifying the marketplace to update**

An ID such as `marketplace_01HxQ3v9KpZ2mTn8RwLc4Ys7`, recognizable by its `marketplace_` prefix, identifies a plugin marketplace in the Claude API. To set that marketplace's default installation setting, a Claude Enterprise organization places the ID at the end of the URL of Update Plugin Marketplace, where it fills the string path parameter `marketplace_id`. Members' personal marketplaces are refused with a 403. Claude Platform (Claude Console) organizations and organizations with HIPAA readiness enabled have no access to the Plugins API.

```
POST /v1/organizations/plugin_marketplaces/marketplace_01HxQ3v9KpZ2mTn8RwLc4Ys7
```